**A stream refuses in the middle of a tool call**

When a refusal lands while a streamed tool-use block is still open, the Claude API returns that refusal and tries no other model. A declined compaction summary ends the same way, as does a refusal whose category is excluded or has no model under default routing. None of these responses suggests an alternative model. Under the server-side fallback beta, all four come back with `null` in `stop_details.recommended_model`.